A mismatch between JS and WASM is the failure that developers are told to guard against when they set optional URLs for Zoom's Probe SDK. To avoid it, those URLs and their versioning should stay aligned with the version of the package in use. The advice comes from the Zoom plugin's probe-sdk skill reference in anthropics/knowledge-work-plugins, where the optional override URLs are `PROBE_JS_URL` and `PROBE_WASM_URL`.